The `models` list in the Python analysis code of the Claude Cookbook guide "Summarization with Claude" (August 7, 2024) holds Promptfoo provider labels, the names under which each model appears in the result columns. Each label is joined with a prompt name to find a column:

```python
models = ["3.5 Sonnet", "3.0 Haiku"]
col = f"[{model}] prompts.py:{prompt}_result"
```

These two values match the checked-in run of Claude 3.5 Sonnet and Claude 3 Haiku. Anyone who re-runs the Promptfoo evaluation has to replace them with the labels in `evaluation/promptfooconfig.yaml`, which are "Sonnet" and "Haiku".